**Q: I'm new to MCP contributing and have an idea for an extension. Do I need to write a whole SEP before I'm allowed to prototype it?**

No. SEP-3392 (Extension Lifecycle, created 2026-09-25) defines an Experimental stage for Model Context Protocol prototypes, and one can start either before or after a SEP is drafted. There are two routes, and each depends on a role. An Extension Maintainer, listed in the repository's `MAINTAINERS.md`, MAY add the extension under `specification/experimental/` in an existing `ext-<area>` repository; that needs only Extension Maintainer approval, meaning a pull request approved by an Extension Maintainer who isn't its author. Alternatively, any Maintainer MAY create an `experimental-ext-<name>` repository. Everything in such a repository counts as Experimental, so it needs no stage directories.